Every time Amara edits the instructions behind her travel agency's itinerary generator, she pastes in three sample trips, reads Claude's answers and decides by feel whether things improved. She suspects this misses regressions and wants a repeatable way to score her changes.

The "Prompt evaluation" module of the Claude Academy course "Claude with Google Cloud's Vertex AI" addresses this. An eval, short for evaluation, is a test of how well a prompt performs. The module walks through a typical eval workflow, then generating test datasets and running the eval. It finishes with two lessons on scoring: model based grading and code based grading.

Amara's three hand-picked samples correspond to the lesson on generating test datasets, and her scoring by feel corresponds to the two grading lessons. This is the second module of the course, and it ends with a quiz on prompt evaluation.